**Q: My app sometimes can't decide about a tool call on the spot. Is there a way to put the call on hold and come back to it, rather than refusing it?**

Return `"defer"` as the `permissionDecision` from a `PreToolUse` hook, the Claude Agent SDK event that fires when a tool call is requested. The turn then ends with a result message whose `stop_reason` is `"tool_deferred"`, and you can resume the call later.

```python
async def hold_call(input_data, tool_use_id, context):
    return {
        "hookSpecificOutput": {
            "hookEventName": input_data["hook_event_name"],
            "permissionDecision": "defer",
        }
    }
```

Check for `"tool_deferred"` on the result message to recognize this case. If another `PreToolUse` hook returns `deny` for the same call, the denial takes priority over your `defer`.